An administrator on a Claude Enterprise plan may open the "⋮" menu on a member's row and find no way to inspect that person's combined permissions. One explanation is that the member is a User, Admin, Owner, or Primary Owner; these built-in roles supply permissions directly, so there is nothing to add up. Another is that the member is set to "Custom" but none of their groups has a custom role assigned. Only a "Custom" member with one or more group-assigned custom roles shows the "View effective role" option.